A mobile game studio's coding agent has one sprawling prompt that covers editing code, hunting bugs and writing tests. Every job runs with the same tools and the same model.

When subtasks call for different skills, Claude Managed Agents (beta) supports dedicated specialists in a multiagent session. Each specialist is a separate agent with its own model, a narrow `system` prompt and only the tools it needs. A concurrency reviewer on `claude-sonnet-5-6` might get just `read`, `glob` and `grep`, while a test writer keeps tools for adding and running tests.

After creating `reviewer` and `test_writer` with `client.beta.agents.create`, the studio lists their IDs next to `self`, a copy of the lead, in the lead's Python configuration:

```python
multiagent={"type": "multiagent_20261001",
            "subagents": {"type": "enabled",
                          "predefined_agents": [reviewer.id, test_writer.id, {"type": "self"}]},
            "workflows": {"type": "enabled"}}
```